Timing matters when confirming a subagent's tool call in Claude Managed Agents (beta): a confirmation sent before the call's event reaches the primary (session-level) stream can get a 400 error. The IDs in an idle event's `stop_reason.event_ids` can arrive that early, so don't let them trigger your reply. React to each call's own event on the primary stream, and answer the calls whose `evaluated_permission` is `ask`.